**Q: Autocomplete shows `criticalSystemReminder_EXPERIMENTAL` on my agent config. What is it, and does it replace `prompt`?**

It doesn't replace it. In the TypeScript Agent SDK, `prompt` remains the required system prompt of an `AgentDefinition`, the type that configures a programmatically defined subagent. `criticalSystemReminder_EXPERIMENTAL` is a separate, optional string holding a critical reminder that gets added to the system prompt. As the suffix says, the option is experimental.

```typescript
const migrator = {
  description: "Use this agent to write database migrations",
  prompt: "You write database migrations.",
  criticalSystemReminder_EXPERIMENTAL: "Never edit a migration that has already been merged."
};
```